Two engineers at a logistics company disagree about a Zoom Contact Center integration. One points to a sample project, the other to the files shipped with the SDK, and their manager wants a rule for deciding.

The contact-center skill of the partner-built Zoom plugin for Claude gives one in its samples validation. It advises treating samples as "architecture guidance, not immutable source of truth," and resolving conflicts in this order:

1. Current official docs.
2. Current platform API reference.
3. Latest shipped SDK headers/binaries.
4. Samples.

The same validation found drift, including a deprecated iOS error callback in older samples and conflicting values in some public sample manifests. Under this order, the latest shipped headers or binaries outrank the sample, but the manager has both engineers check current official docs and the current platform API reference first, since those outrank both.